**conversationId belongs in request options, not the Messages body (TypeScript SDK)**

*For OpenTelemetry tracing, I put `conversationId` beside `model` and `max_tokens` in `client.messages.create`. Is that the right spot in `@anthropic-ai/sdk`?*

It's the wrong argument. The first argument to `client.messages.create` is the request body, and the second is the request options. The Anthropic TypeScript SDK reads a per-call conversation ID from the options, under the `openTelemetry` key:

```typescript
const message = await client.messages.create(
  {
    model: "claude-opus-5-6",
    max_tokens: 1024,
    messages: [{ role: "user", content: "What did we decide?" }],
  },
  { openTelemetry: { conversationId: "conv_42" } },
);
```

Passed this way, `conv_42` applies to that one call. Take the field out of the body and leave `model`, `max_tokens` and `messages` there.